**Q: My integration tests need Postgres, Redis, and a few containers. Does a Claude Code cloud session have any of that, or just language runtimes?**

All three are pre-installed. Claude Code cloud sessions include Docker (docker, dockerd, and docker compose) and two databases, PostgreSQL 16 and Redis 7.0. The databases aren't running by default, so ask Claude to start the ones you need. It runs these commands:

```bash
service postgresql start
```

```bash
service redis-server start
```

For containers, ask Claude to run `docker compose up`. Pulling images depends on the cloud environment's network access level. The session also has everyday utilities installed: git, gh, jq, yq, ripgrep, tmux, vim, and nano.